An environment artist at a small studio, Ilse, is working on a fictional island level. It doesn't have to match any particular island, but it should look as if it could be real. She also isn't sure which website or tool produces that kind of ground.

Both parts of her question fall within the stated use of `3d-terrain-design-for-games`, one of the two components of the 3D Terrain Design for Games plugin on the Claude marketplace. Its description covers three kinds of request. One is needing the landscape, terrain or heightmap of a real place for a game. Another is needing one that should look like a real place, which is Ilse's case. The third is asking where to get one, or which website or tool makes one.

The plugin's listing names Unity, Unreal Engine and Godot as the engines it provides landscapes for.